**Letting other sandboxed sessions edit a runner's folder**

On macOS and Linux, a sandboxed Claude Code session that needs to edit a certain folder of a self-hosted runner must either start inside that folder or have it allowed in user settings or managed settings. This limit on other sessions was a breaking change in Claude Code 2.1.345, released December 10, 2026. The folder is the one given to the runner with `--base-dir`.